# Liability Caps and Indemnities in the /review-contract Skill

The `/review-contract` skill in the legal plugin of Anthropic's knowledge-work-plugins repository reviews contracts against an organization's negotiation playbook. It assists with legal workflows but does not give legal advice. Its guidance links limitation of liability to indemnification.

**The cap.** Claude is told to establish the cap amount (a fixed dollar figure, a multiple of fees, or uncapped), whether it is mutual, and whether it runs per-claim, per-year or in aggregate. Carveouts, the liabilities left outside the cap, are checked as well. A second check covers whether consequential, indirect, special or punitive damages are excluded, whether that exclusion is mutual, and what is carved out of the consequential damages exclusion.

Four problems recur, according to the skill: a cap at a fraction of fees paid, such as "fees paid in the prior 3 months" on a low-value contract; asymmetric carveouts favoring the drafter; carveouts so broad that the cap effectively disappears, such as "any breach of Section X" where Section X covers most obligations; and no consequential damages exclusion for one party's breaches.

**The indemnity.** Review points are mutuality, the triggers (IP infringement, data breach, bodily injury, breach of reps and warranties), and capping, which often falls under the overall liability cap and is sometimes absent. Procedure covers notice, control of the defense and the right to settle. Claude also checks whether the indemnitee must mitigate and how the indemnity relates to the liability clause.

**Where they meet.** The skill calls indemnification for "any breach" too broad, since it essentially converts the cap into uncapped liability. It also lists a unilateral IP infringement indemnity when both parties contribute IP, no right to control the defense of claims, and obligations that survive termination indefinitely.